# Which Delete a Vault request fits your platform?

The beta Delete a Vault endpoint can be called on the Claude API directly, on Claude Platform on AWS, or on Google Cloud (Anthropic managed). All three curl examples use the method `DELETE` and send `anthropic-version: 2026-10-21` and `anthropic-beta: managed-agents-2026-04-01`. They differ in URL, credentials and the place where a workspace ID goes.

**You call the Claude API with an Anthropic API key.** Use `https://api.anthropic.com/v1/vaults/$VAULT_ID` and pass the key as a bearer token. This example carries no workspace ID.

```bash
curl https://api.anthropic.com/v1/vaults/$VAULT_ID \
    -X DELETE \
    -H 'anthropic-version: 2026-10-21' \
    -H 'anthropic-beta: managed-agents-2026-04-01' \
    -H "Authorization: Bearer $ANTHROPIC_API_KEY"
```

**You use Claude Platform on AWS.** The URL includes your region: `https://aws-external-anthropic.$AWS_REGION.api.aws/v1/vaults/$VAULT_ID`. The workspace travels in a header, `anthropic-workspace-id: $ANTHROPIC_AWS_WORKSPACE_ID`. AWS SigV4 request signing takes the place of the Anthropic API key:

```bash
--aws-sigv4 "aws:amz:$AWS_REGION:aws-external-anthropic" \
--user "$AWS_ACCESS_KEY_ID:$AWS_SECRET_ACCESS_KEY" \
-H "x-amz-security-token: $AWS_SESSION_TOKEN"
```

**You use Google Cloud (Anthropic managed).** Both the project and the workspace ID are part of the URL path:

```
https://claude.googleapis.com/v1/projects/$ANTHROPIC_GOOGLE_CLOUD_PROJECT/locations/global/workspaces/$ANTHROPIC_GOOGLE_CLOUD_WORKSPACE_ID/invoke/v1/vaults/$VAULT_ID
```

The bearer token here is a Google access token produced by `gcloud`:

```bash
-H "Authorization: Bearer $(gcloud auth application-default print-access-token)"
```

| Platform | Credential | Workspace ID in the example |
|---|---|---|
| Claude API | Anthropic API key | Not sent |
| Claude Platform on AWS | AWS SigV4 signature | Header |
| Google Cloud (Anthropic managed) | Google access token | URL path |